**A 400 error after removing a beta header**

An integration written for the structured outputs beta starts failing with 400 errors if its beta header is dropped while the schema stays in the old request field. There are two ways to fix it on the Claude API. The recommended one relocates the schema to a field that works without any beta header. The other restores the `structured-outputs-2025-11-13` header and continues on a deprecated field, which is named `output_format`.

```text
Deprecated, beta header required:  output_format
Current, no beta header:           output_config.format
```